Claude Tag is used at Carvana, the large North American online car retailer, as the first investigator of production alerts. According to Anthropic's customer case study of Carvana, Claude Tag can begin investigating as soon as an alert reaches Slack. It identifies which team owns the affected code and posts a root-cause analysis in the format that team prefers. All of this happens before an engineer begins manually working through the issue.